**Capping a passenger count at ten in a tool schema**

A backend that accepts one to ten passengers, a destination and a departure date can state those limits in a Claude API tool definition. An integer `enum` lists the allowed counts, `"format": "date"` covers the departure, `required` names the two mandatory fields, and `"additionalProperties": False` shuts out extra keys. Enforcement comes from strict tool use, shown in this Python SDK definition and guaranteed when the stop reason is `tool_use`:

```python
tools=[
    {
        "name": "search_flights",
        "strict": True,
        "input_schema": {
            "type": "object",
            "properties": {
                "destination": {"type": "string"},
                "departure_date": {"type": "string", "format": "date"},
                "passengers": {
                    "type": "integer",
                    "enum": [1, 2, 3, 4, 5, 6, 7, 8, 9, 10],
                },
            },
            "required": ["destination", "departure_date"],
            "additionalProperties": False,
        },
    }
]
```